A researcher in a computational biology lab leaves Claude Code running overnight with nobody watching. In the morning she finds that one of the helper agents hit a usage limit and simply waited for the limit to reset, holding up the rest of the job. She would rather that wait had ended.

Claude Code 2.1.336 added an environment variable for this: `CLAUDE_CODE_RETRY_WATCHDOG_MAX_SUBAGENT_MODEL_LIMIT_WAIT_MS`. With it, unattended retry mode can end a subagent's wait at some usage limits instead of sleeping until they reset. A subagent is the kind of helper agent that stalled in her run. She sets the variable in the environment of her overnight job. It works through unattended retry mode, and it applies to some usage limits, not to every one.